**Arithmetic exercise: how many keep-alive reads equal one 1-hour write premium?**

Take a cached prefix of 100,000 tokens on the Claude API and price two ways of surviving a pause. One pays more up front for the 1-hour prompt cache. The other keeps the 5-minute cache and sends a keep-alive, a `max_tokens: 0` request on the unchanged prefix, every 4 minutes counted from the start of the previous request.

Prices per million tokens, in USD:

| | Claude Fable 5.1 (launch prices) | Claude Fable 5.2 (list prices) |
| --- | --- | --- |
| Input | $10 | $8 |
| 5-minute cache write | $12.50 | $10 |
| 1-hour cache write | $20 | $16 |
| Cache read | $0.25 | $0.20 |
| Output | $50 | $40 |

**Step 1: the premium.** On Claude Fable 5.1, writing the prefix costs $1.25 for 5 minutes or $2.00 for 1 hour, a $0.75 difference. On Claude Fable 5.2 it is $1.00 against $1.60, a $0.60 difference.

**Step 2: one keep-alive.** Re-reading the prefix costs $0.025 on Claude Fable 5.1 and $0.02 on Claude Fable 5.2. In Anthropic's August 26, 2026 runs on Claude Fable 5.1, every answered keep-alive refreshed the cache and reported no output tokens.

**Step 3: divide.** Thirty reads of the prefix equal the premium on either model.

The ratio is high on Claude Fable 5.1 because its cache read costs 0.025x the input price while its cache writes keep the standard multipliers. Keep-alives are therefore cheap, and the 1-hour premium is usually the larger bill. Keep-alives recur through every pause, however, and Anthropic measured one exception: with 45-minute pauses, the keep-alive requests cost more than the premium. Cache read prices differ by model, so redo the steps with another model's own prices.